# Briefing: What Can Shift Under `anthropic_beta_skills`

**Subject.** The `anthropic_beta_skills` data source lists skills and hands them to a Terraform configuration through `items`, a read-only list of objects. It belongs to the Anthropic Terraform provider, whose only official address is `anthropics/anthropic`. Three points matter to anyone who maintains or reviews a configuration built on it.

**The provider is in public beta.** It is pre-release software, and Anthropic states that continued development may bring breaking changes that require updates to a configuration. Reviewers should expect that code using this data source may need revision as the provider develops.

**Skill IDs have no guaranteed shape.** Each object in `items` has an `id`, the unique identifier for that skill. Its format and its length may both change over time. Passing the value along as a whole string is consistent with that warning, whereas validation that assumes a fixed length or pattern could stop matching.

**Beta header values come from two places.** The data source has an optional `betas` argument, a list of strings. Those values go into the `anthropic-beta` header in addition to the `betas` configured on the provider. Anyone working out which values accompany this data source's requests has to look at both the provider's setting and the data block.

In the configuration below the block sets no `betas` of its own, so it adds nothing to the provider's values, and the output passes each `id` through without inspecting it:

```hcl
data "anthropic_beta_skills" "all" {}

output "skill_ids" {
  value = [for s in data.anthropic_beta_skills.all.items : s.id]
}
```